**Worked Example: Handling a New Lead with Claude and Zapier**

Among the requests suggested on the Claude marketplace listing for the Zapier connector is this one: "When a new lead comes in, add it to my CRM and text me." The sentence has three parts, and each matches something the listing covers.

**Part 1: the trigger.** "When a new lead comes in" is the event that starts the automation. A user who collects leads through ads could choose Facebook Lead Ads, and one who uses forms could choose Typeform, Jotform or Google Forms. Other listed triggers include Shopify orders, Stripe payments, Calendly bookings, new Google Sheets rows, Gmail or Outlook email, and webhooks.

**Part 2: the CRM step.** A CRM is a customer relationship management system. The listing says that contacts and deals can be added or updated in HubSpot, Salesforce, Pipedrive, Follow Up Boss, HighLevel or Zoho CRM.

**Part 3: the message.** "Text me" falls under messages, where the listing names Twilio, SMS and WhatsApp. The same category includes Gmail, Outlook and Mailchimp, along with Slack, Teams, Telegram and Discord.

**Putting it together.** The user gives the description in plain words. Claude then builds the automation and tests it, and turns it on once the user approves.

For a lead who later becomes a customer, the finance and operations category is the relevant one. It covers QuickBooks Online, Xero, Stripe, Shopify, Square and Jobber, and the listing suggests asking, "Which QuickBooks invoices are unpaid?"